**Inclusion proofs do not reveal the leaf version**

An inclusion proof from the beta Access Transparency transparency log (Claude Compliance API) shows that a leaf, the entry for one event, is in the log. It does not name the leaf's version, and neither does the Activity Feed. Only the leaf's own bytes in an entry bundle carry it. Verification works without it. Rebuild the entry under each version whose fields include every optional field that the served event has as a string, and under no other. With no such field, use every version. The event passes when the proof matches any one resulting leaf hash.